**Q: Is there any way to know whether my long-running agent's context got summarized, and when? Managed Agents, Amazon Bedrock.**

Yes, look for `agent.thread_context_compacted` events. In the response of the beta List Events (Amazon Bedrock) endpoint, this event indicates that context compaction, meaning summarization, took place during the session. Its `processed_at` field is a date-time that tells you when the compaction was processed. The only other fields are `type` and `id`.

To see the most recent compaction first, filter with `types[]` and set `order` to `desc`, since results are sorted by `processed_at` and the default is `asc`:

```http
GET /anthropic/v1/sessions/{session_id}/events?types[]=agent.thread_context_compacted&order=desc
```